Volume loss does not prevent a self-hosted Claude Managed Agents session on Docker Compose from continuing, but it limits what the session gets back. The volume is the per-session storage behind `/workspace`, the agent's working directory. When a session goes on after that volume has been removed, its Git repositories are cloned again. None of its other files return.